**List of advisor tool error codes?**

*Building log alerts for Claude's advisor tool. Which `error_code` values exist?*

Seven. The advisor tool (Messages API, beta) lets an executor model consult an advisor model, and a failed call returns an `advisor_tool_result_error` carrying one of these codes:

| `error_code` | Cause |
| --- | --- |
| `max_uses_exceeded` | The turn hit the tool definition's `max_uses` cap; later advisor calls in that turn get the same code |
| `too_many_requests` | The advisor's inference was rate-limited |
| `overloaded` | The advisor's inference ran into capacity limits |
| `prompt_too_long` | The transcript was too big for the advisor model's context window |
| `execution_time_exceeded` | The advisor's inference timed out |
| `model_not_found` | The advisor model you configured isn't available |
| `unavailable` | Any advisor failure not covered above |

Whichever code appears, the executor continues without further advice and the request doesn't fail.